A two-organization setup is how a company offering Enterprise Frontier Safeguards (EFS) on Claude Platform keeps protected health information (PHI) out of EFS. The current organization goes on carrying customer traffic that has PHI, and it doesn't get EFS. A second organization handles customer traffic without PHI. That second one is set to **Customer use** and is distinct from the company's internal organization.